The options table has five columns and one row for each lever (a candidate latency change) looked at during a measured latency search, in which many changes to a Claude API workload are weighed on an eval. Its header is:

```
Option | What it moves | Status | Result: seconds, quality, cost | Note
```

The final column, Note, has two jobs. It states which route measured the lever, and where the lever is a trade, it states what that trade gives up.